Marta runs a design studio's team channel and has two things to tell Claude: a passing preference about how mockups are named, and a firm rule about tone that every thread must follow. She wonders whether both go to the same place.

In Claude Tag, feedback given in a channel lands in one of two places: memory or channel instructions. Claude writes memory itself, either on its own or when someone asks, and memory is advisory. Channel instructions are written deliberately by a person, Claude reads them in every new thread, and they outrank memory.

For the naming preference, Marta can simply tell Claude in the channel with `@Claude remember for this channel: …`. The tone rule belongs in the channel instructions, which she opens through the Configure link under any Claude reply.